**How to get started with the Monta plugin for Claude**

The Monta plugin lets Claude work with electric vehicle (EV) charging infrastructure through the Monta API by linking Claude to Monta's hosted MCP server. These steps cover the path from installation to a first look at its features.

1. **Create credentials.** The plugin needs Monta API credentials. They come as a pair, a Client ID and a Client Secret, and you create them in Monta Hub.

2. **Install the plugin.** Its Claude marketplace page is claude.com/marketplace/plugins/monta. The package includes a connector called Monta API, whose destination is partner-api-mcp.monta.app.

3. **Run the setup command after installing.**

```
/monta:setup
```

The plugin's skill named setup handles this stage. It connects Claude to the Monta API and then verifies that the connection works.

4. **See what the plugin offers.**

```
/help
```

This command shows the plugin's capabilities grouped by area, and it includes example prompts.

**If you get stuck.** The setup skill is meant for more than the moment of installation. Its description names several occasions for using it: when the user installs the Monta plugin, when the user runs /monta:setup, when the user asks how to get Monta API credentials, and when the Monta tools are missing. A person who has not yet obtained a Client ID and Client Secret can therefore ask Claude how to get them, since that question falls within the skill's scope.